**Password-protected pages, CAPTCHAs and licensed data**

Pages protected by a password are not accessed when data is gathered for training Claude, and CAPTCHA controls are not bypassed. Data that arrives through licensing is handled with a different check, namely due diligence on what is being licensed. The aim in each case is to reduce how much the training process affects the privacy of individuals. All three practices belong to Anthropic's privacy safeguards during data collection and training.